From version 0.2.0 of Anthropic's beta Terraform provider, one kind of Claude API credential takes its workspace from the configuration: an API key with no workspace scope, provided it isn't an Admin API key. Apart from that case, a provider block running on an organization-level credential has to leave the workspace unnamed. The argument involved, both in the rule and in its exception, is `workspace_id`.